Support staff sometimes need to tell a user how to disconnect an app from their Claude account without the developer's help. This also serves when the app's own revocation request returned an empty `revoked_connection_ids` list and the link might still be active. For apps using the Sign in with Claude beta, the directions are short: on claude.ai, go to **Settings > Account** and unlink the app in **External apps you signed in to with Claude**.